**Q: My attached stores vary from session to session. Should I template the mount paths into the agent's prompt each time?**

Skip the templating. Claude Managed Agents adds a short description of every mounted memory store (beta) to the system prompt automatically. For each one, the agent is told five things: the display name, the mount path, the access mode, the store's `description`, and any `instructions` you supplied when attaching it.

Your effort is better spent on the two text fields you control. Write a `description` at store creation that says what the store contains, and use `instructions`, capped at 4,096 characters, for guidance specific to one session. This describes mounted directories; on Amazon Bedrock the agent reaches stores through memory tools the service runs.